Somewhere among years of Canva worksheets and slide decks, a middle school science teacher has a lesson on volcanoes. He cannot remember its title, and once he finds it he wants to check what it says before reusing it this term.

The Canva connector for Claude has six tools for finding and reading Canva designs. They are `search-designs`, `get-design`, `get-design-pages`, `get-design-content`, `search` and `fetch`. Going by the names, `search-designs` and `search` cover the hunt, `get-design` and `fetch` cover retrieval, and `get-design-pages` and `get-design-content` reach the pages and the content of a design. The connector's listing in the Claude marketplace also says users can browse and summarize Canva designs directly from Claude, which matches his wish to review the lesson. He adds the connector by selecting "Add to Claude" on that listing.